If nginx sits in front of an app that uploads files for Zoom Scribe's synchronous fast mode, its `client_max_body_size` setting should be raised to equal or exceed the server-side upload limit. The partner-built Zoom plugin in anthropics/knowledge-work-plugins gives this check in its Scribe troubleshooting guide for a case where the reverse proxy likely turned the upload away before the app ever received it. The error seen in that case is `413 Request Entity Too Large`.